Data can land in Anthropic-managed storage for a period after you pick your own bucket for a workspace, and having a Legacy Zero Data Retention (ZDR) arrangement doesn't rule this out. The period lasts until the bucket selection takes effect. The data concerned is Sealed Safety Data, which your bucket is meant to receive once the change applies. This behavior belongs to Enterprise Frontier Safeguards (EFS), the beta feature that you turn on per workspace on Claude Models on Google Cloud (Anthropic managed).